Tagging projects one at a time in claude.ai stops being practical once an organization has too many of them. A related problem appears when the codes live in a different system that claude.ai should match. A Claude Enterprise organization can solve both by having its own software write the labels, for instance assigning `CC-2075` under `cost_code` to a project. The labels are project tags (beta), and the software sets them through the Admin API.